**Q: I want an unattended debugging agent that reasons carefully but can't loop forever. What do I set, and is the work lost if it hits the cap?**

Set a turn limit and a high effort level. In the Claude Agent SDK, a turn is one pass through the agent loop, and capping turns prevents runaway sessions. `effort` set to `"high"` gives thorough reasoning for complex debugging.

```python
options = ClaudeAgentOptions(max_turns=30, effort="high")
```

The TypeScript equivalent is `maxTurns: 30` and `effort: "high"`.

Hitting the cap doesn't lose the work. The result message arrives with subtype `error_max_turns` and still carries `session_id`, so you can resume that session by its ID with a higher limit. A single-shot `query()` raises after yielding this error result, so wrap the loop in a try block.